**Which setting controls the maximum wait time or key repeat for computer use? I can't find one.**

There's no SDK limit to adjust. The computer toolset (beta, Python and TypeScript Claude SDKs) doesn't limit a `duration`, a `repeat` count, or a `scroll_amount`. Your driver, the class that operates the desktop, has to refuse input such as a `wait` of several minutes, a very large `repeat` or `scroll_amount`, or a point outside the screenshot.

Refuse with `ToolError` instead of moving the value into range. Inside a TypeScript `key` method, with `MAX_REPEAT` as a limit that you choose:

```typescript
const repeat = input.repeat ?? 1;
if (repeat > MAX_REPEAT) {
  throw new ToolError(`repeat ${repeat} is above ${MAX_REPEAT}`);
}
```

Python drivers raise it. Claude reads the message and can send a corrected call.